`Access restricted by network policy. Contact IT Administrator.` is the text of a 403 error that a program can receive when it calls the Claude API from inside a Claude Code session running behind the self-hosted Agent Proxy. One cause is the API key that the program uses: the key belongs to a different organization. Keys from other organizations have to be allowed through the Agent Proxy before such calls can succeed. A foreign key is only one possible cause of this message, so check which organization owns the key before changing anything.